**Errors from Get Skill**

Get Skill (`GET /v1/skills/{skill_id}`), the Claude API's beta endpoint for retrieving one skill, lists two error codes:

- `claude_code_key_creator_not_member`, HTTP status 400
- `organization_on_hold`, HTTP status 400

Each code arrives in the response body as the value of `error.details.error_code`. Like every method of the Claude API, the endpoint can also return the general HTTP errors.